A beekeeping cooperative's hive-log assistant has collected duplicate notes. The volunteer writing a de-duplication script asked for the permission with "delete" in its name, received `DeleteMemoryStore`, and still cannot remove a single note.

On Claude Platform on AWS, `DeleteMemoryStore` authorizes deleting the store itself. Changes to individual memories, and redaction of a memory version, map to the AWS IAM action `UpdateMemoryStore`:

```text
POST   /v1/memory_stores/{id}/memories
POST   /v1/memory_stores/{id}/memories/{id}
DELETE /v1/memory_stores/{id}/memories/{id}
POST   /v1/memory_stores/{id}/memory_versions/{id}/redact
```

The script needs `UpdateMemoryStore` in place of `DeleteMemoryStore`. The mapping also affects deny policies. Denying `aws-external-anthropic:Delete*` blocks neither single-memory deletion nor version redaction, and denying `aws-external-anthropic:Create*` still allows new memories to be created.